After a refactor, a customer-support chatbot vendor notices that one code path for a retail client no longer passes a project ID to Amazon Bedrock. Nothing had alerted anyone, because Claude kept answering.

That silence is expected. Enterprise Frontier Safeguards (EFS) keeps retained prompts and responses in storage the customer controls, and a platform's EFS request has to meet these conditions: it goes to the `bedrock-runtime` endpoint in the project's Region, it names the end customer's project, and it names the user profile linked to that project, which identifies the end customer to Anthropic.

The two IDs fail differently. Leaving out the profile, or sending a different one, produces a 400 error. Leaving out the project can result in the request being served without EFS and without any error. The vendor therefore adds its own check that every request for an EFS client carries a project ID before it leaves the service.